The computer-use-best-practices quickstart in anthropics/claude-quickstarts pairs with a companion document, the computer-use best-practices guide. That guide is at https://claude.com/blog/best-practices-for-computer-and-browser-use-with-claude. According to the quickstart's README, the reference implementation and the guide are intended to be read side by side, so the code is meant to be studied with the guide open next to it.